Mei-Ling is building an internal dashboard that lists changes to tool permissions, one row per tool. In testing, a row appears with a lone asterisk where the tool's name should be, and she suspects a parsing bug.

The asterisk is correct. In the Compliance API activity feed (`GET /v1/compliance/activities`), the `mcp_tool_policy_updated` activity records that the permission restriction for an MCP (Model Context Protocol) tool was set or cleared. Its `tool_name` field normally holds the tool's name, but it holds `*` when the change applies to the default for the whole MCP server. An excerpt of such a record:

```json
{
  "type": "mcp_tool_policy_updated",
  "mcp_server_name": "Inventory",
  "tool_name": "*"
}
```

Her dashboard should label that row as the server-wide default for the server named in `mcp_server_name` rather than treat `*` as an individual tool.